A clear pass or fail verdict, with a pass given only if the criteria are met, is the last of six steps for an agent that validates, checks or verifies. It gets there by loading the criteria, scanning the target, checking the rules, collecting violations and assessing their severity. The template that sets this sequence and addresses the agent as an expert validator is Pattern 3 in `system-prompt-design.md`, in the plugin-dev toolkit of Anthropic's `claude-plugins-official` repository.